On Monday a Claude-powered commit-message writer passed four more eval cases after a prompt change. On Tuesday, with no code touched, a repeat run turned four cases from pass to fail or the reverse. The developer no longer knows what Monday's gain meant.

The `/claude-api hillclimb` workflow, which improves an app against a fixed eval round by round, files this under variance. Its tell is that pass/fail flips between identical-code runs are as large as the round-over-round change in score. At that point the lever being pulled, the prompt in this case, has reached its noise floor, and further edits to it can't be told apart from chance. Three options remain: report the best variant so far, raise the number of reps (repeat runs per case), or change the target. Extra reps can be appended to a variant's `results.jsonl`, and to baseline's for a fair comparison.